**"A dime" versus "a small silver coin with a ridged edge"**

If a math item asks what a pictured coin is worth, describing the figure as "a dime" performs the recognition for the student, while "a small silver coin with a ridged edge" leaves it to them. Likewise "Point C is 3 jumps from 0" removes the counting that "points A, B, C and D, one on each mark after 0" preserves. To get this right, Claude identifies the single task the item sets before writing the description. The rule is part of Anthropic's `k12-check-for-understanding` skill in the anthropics/k12-teacher-skills repository.